**Sessions started by people work fine on our self-hosted Claude Code runners, but every bot-created one exits in the wrapper. We filter on `startswith("user:")`. Is the token broken?**

The token is fine, and your filter is doing what it says. In the session JWT, the `act.sub` claim starts with `user:` for a human creator. Sessions created by an organization service identity, such as bot and agent sessions, carry an `agent:` subject instead. This filter therefore refuses them:

```bash
jq -re '.act.sub // "" | select(startswith("user:"))'
```

If your environment is meant to serve those sessions, decide explicitly whether the wrapper script falls back to a default credential for them instead of exiting. Claude Code self-hosted environments are in public beta on Team and Enterprise plans.